**Q: `last_error` on our Anthropic telemetry destination just says `TLS failure`. Is there more detail in there somewhere, and how do I work out the cause?**

The message itself won't carry more. In the Anthropic Terraform provider's `anthropic_beta_telemetry_destinations` data source, `delivery_health.traces.last_error` describes the most recent failed delivery, and it never contains the endpoint's response body, a header value, a network address or TLS details. A `TLS failure` message therefore comes without TLS specifics, and a message such as `HTTP error (status 503)` comes without the body that your endpoint returned. To learn the likely cause of each error, consult the OpenTelemetry export guide.